A developer who wants one capable Claude model to fan subtasks out to cheaper models needs a coordinating agent, a set of callable subagents, and a separate model choice for every one of them. For example, Claude Opus 5.5 can coordinate while Claude Sonnet 5.5 subagents each take one part of the job. On the Claude Platform, this setup is built in Claude Managed Agents through its multiagent orchestration feature.